**Two colleagues, two interfaces, one vocabulary**

Tomás likes clicking through a browser, while his teammate Hana works only in a terminal. Both stress the same Model Context Protocol (MCP) server, and Hana wonders whether "concurrency" in his browser form means what it means in her command.

It does, because load testing in the MCP Inspector has a single engine behind three front ends: the web client, the CLI and mcpdo. The settings, their defaults and the summary fields mean the same thing in each. If Hana omits `--load-concurrency`, she gets the default of `10` calls in flight, and that setting is the one Tomás sees as concurrency.

The measured latencies can still differ. A web client run happens in the browser, so its figures include the browser-to-backend hop and the recording of each call in the monitoring sidebar.